One of three key items flagged in an Anthropic newsletter review was cleared within minutes, and nobody had asked for that follow-up. The information needed to settle it turned up in internal documents. Both the original flags and the unprompted resolution came from Claude Tag, which examines marketing assets first in the legal team's dedicated Slack channel, as recounted in an Anthropic post dated August 28, 2026.